**Self-removal from the tenant administrator list**

The tenant administrator list in Claude for Government, which grants access to the tenant admin portal, does not let you remove yourself. If your own access needs to be removed, ask another tenant administrator to do it. That colleague clicks **Remove** next to your name on the Admins page.